**In dollars, what's the hit if I move a 100K-token Claude conversation from the short cache to the long one?**

Anthropic priced it from the `usage` fields at list prices, at just over 100,000 tokens with `max_tokens` at 16. In a conversation held in the 5-minute prompt cache, the first 1-hour request that adds a turn writes the whole prompt at the 1-hour price. The table sets that request beside a turn that read the cache:

| Model | First 1-hour request (USD) | Cache-reading turn (USD) |
| --- | --- | --- |
| Claude Fable 5.1 | $2.01 | $0.026 |
| Claude Opus 5.5 | $0.80 | $0.020 |
| Claude Sonnet 5.5 | $0.40 | $0.010 |
| Claude Haiku 5.5 | $0.10 | $0.005 |

Claude Haiku 5.5 is billed at its long context prices here.